A game studio that generates character dialogue with Claude wants a terminal printout of every throughput ceiling its organization has. The developer has started sketching a loop to request page after page.

The Rate Limits API in the Python SDK makes that loop unnecessary: iterating the result of `client.organization.rate_limits.list()` fetches further pages automatically. The default client reads an Admin API key from `ANTHROPIC_API_KEY`.

```python
client = anthropic.Anthropic()

rate_limits = client.organization.rate_limits.list()

# Automatically fetches more pages as needed.
for entry in rate_limits:
    models = f" ({', '.join(entry.models)})" if entry.models else ""
    print(f"{entry.group.type}{models}")
    for limit in entry.limits:
        print(f"  {limit.type}: {limit.value}")
```

Each entry is one rate limit group, and `entry.group.type` gives its kind. The code tests `entry.models` before joining because it is null for groups that aren't model groups. Every item in `entry.limits` has a `limit.type` and a `limit.value`.